The cluster-specific issuer route lets Google Kubernetes Engine (GKE) pods use Workload Identity Federation (WIF) with the Claude API without any link between their Kubernetes service account and a Google service account. The pod mounts a projected `serviceAccountToken` volume, and the token's issuer is the cluster's own OpenID Connect (OIDC) issuer:

```text
https://container.googleapis.com/v1/projects/PROJECT/locations/REGION/clusters/CLUSTER
```

That URL names one project, one location and one cluster, so it is specific to that cluster, unlike `accounts.google.com`. Setup for this route follows the WIF with Kubernetes pattern.